Valid values for `expires_in_seconds`, the Claude Files API upload parameter that sets when a file expires, are whole numbers from 3,600 to 7,776,000. The lower bound equals 1 hour and the upper bound equals 90 days, both counted from the upload. This Python call (Anthropic SDK 0.124.0 or later, no beta header) uses the minimum:

```python
import anthropic
from pathlib import Path

client = anthropic.Anthropic()
brief = client.files.upload(file=Path("report.pdf"), expires_in_seconds=3600)
```